# Troubleshooting a cluttered skills list in a Claude Team or Enterprise organization

Users find their skills in **Customize > Skills**, where the Organization skills section holds skills that an owner provisioned (added for everyone) and skills published to the organization. The entries below cover complaints an owner may hear about that list.

**"I can't tell what these skills are for."**
Look at the names. A label such as "misc-tools" forces people to click into the skill and preview it. Give each provisioned skill a descriptive name, such as "Meeting notes summarizer," so that its purpose is obvious at a glance.

**"Skills I never use are switched on for me."**
Skills that an owner provisions are enabled by default for everyone. A user can toggle one off, though a user can't delete it. For owners, the guideline is to reserve enabled-by-default status for skills that most users find broadly useful and to leave specialized skills disabled by default for people who don't need them.

**"A skill showed up in the organization library and no owner checked it."**
Check the Publishing setting. With Publishing on "Open," whatever a user publishes lands in the organization library with no review and is available to the entire organization. Switch Publishing to "Requires review" to have an owner check skills and plugins before they reach everyone.

**"We want a provisioned skill gone."**
An owner opens the "Inventory" tab in **Organization settings > Plugins & skills**, clicks the menu button at the end of the skill's row, and selects "Remove from library." The skill then disappears from users' skills lists.